**Breakout rooms, captions and .NET access on Windows**

Breakout rooms, real-time speech-to-text, a collaborative whiteboard and annotations over a shared screen are features that a custom Windows video application may call for. So are in-session chat, command channels, and live streaming to an RTMP endpoint such as YouTube. A team working in C# additionally needs a way to reach a C++ library from .NET, which a C++/CLI wrapper provides. The Zoom plugin's `video-sdk/windows` skill attributes all of these to the Zoom Video SDK for Windows, where breakout rooms are called subsessions and speech-to-text is called live transcription.